`IsAICompanionQueryLegalNoticeAvailable` is a method of `IMeetingAICompanionQueryHelper`, the Zoom Meeting SDK for Windows helper for AI Q&A about meeting content. The partner-built Zoom plugin in Anthropic's knowledge-work-plugins repository shows it reporting its result through a bool out-parameter. When that bool is true, two getters on the same helper supply the notice text, each as a `const zchar_t*`, and the app displays the notice to the user.

```cpp
bool isAvailable = false;
queryHelper->IsAICompanionQueryLegalNoticeAvailable(isAvailable);
if (isAvailable) {
    const zchar_t* prompt = queryHelper->GetAICompanionQueryLegalNoticesPrompt();
    const zchar_t* explained = queryHelper->GetAICompanionQueryLegalNoticesExplained();
    // Display legal notice to user
}
```